**Q: If the org checkboxes and the device key disagree on Cowork content capture, who wins?**

Neither overrides the other. When a Cowork session follows both the **Content capture** checkboxes (set in **Organization settings > Data and privacy**) and the `otlpContentCapture` device key, and both are set, its OpenTelemetry events carry only the content that both include.

Say you select **User prompts** and **Tool inputs**, and a device's key lists only `toolDetails`, the category matching **Tool inputs**. Cowork sessions that run on that device then carry tool inputs and no prompt text.

If you set only one of the two, events carry the content that it includes. Cowork monitoring is available for Team and Enterprise plans.